Race officers at a sailing club use an assistant that fetches tide pages and checks the club's entry list. Its transcript code treats every API response as a finished reply, so page contents show up with no visible request for them.

On the Claude API, a turn that mixes a server tool (run by Anthropic, here `web_fetch`) with a client tool (run by the club's code) stays open across two requests. The first response stops with `tool_use`. The API attaches the club's `tool_result` blocks to that still-open assistant turn, runs the deferred fetch, and lets Claude continue.

For a server tool that Claude called directly, the second response starts with the result block answering the earlier `server_tool_use` `id`, followed by new content and a fresh `stop_reason`. The call block is not repeated, so the transcript should match the pair by `tool_use_id` across both responses.